An event-venue company wants planners to upload floor-plan pictures and a thick folder of typed vendor notes, then get back a redrawn seating diagram while they wait.

Claude Opus 4.7 covers the reading half directly. A synchronous Messages API request to it accepts both text and images as input and has a context window of 1M tokens, so the plans and notes can travel together as long as they fit within that size.

The reply is where the design must change. Claude Opus 4.7 outputs text only, so it can't hand back a picture. The developer can have it write out table assignments and positions as text, which the company's own software then draws. That text is limited to 128K output tokens per synchronous Messages API request.